**`idle_timeout.timeout_seconds` on the Claude apps gateway ALB**

The `idle_timeout.timeout_seconds` attribute controls how long the Application Load Balancer (ALB) keeps an idle connection open, and the default is 60 seconds. A Claude apps gateway older than v2.1.229 sends nothing while a Bedrock or Claude Platform on AWS upstream is quiet, such as during extended thinking, so streams can drop partway. Set the attribute to `3600` with `modify-load-balancer-attributes`, or on EKS through the Ingress annotation:

```text
alb.ingress.kubernetes.io/load-balancer-attributes: idle_timeout.timeout_seconds=3600
```

Updating the gateway to v2.1.229 or later also resolves the drops.